The Skill 9 meta-framework in the scientific-problem-selection skill of Anthropic's Bio-Research plugin sets expectations during its preparation phase. It tells users that the process will challenge their assumptions and that they may discover their initial idea needs major revision. In its words, "That's the point—better to know now than after 2 years." It also states a condition: intellectual honesty is required, and the process only works if the user is rigorous.